**What does Anthropic officially list as Claude's strong areas? I need it for a vendor comparison slide.**

There are six. According to Anthropic, current Claude models excel at:

1. Reasoning
2. Coding
3. Multilingual tasks
4. Long-context handling
5. Honesty
6. Image processing

On your slide, note that the claim is about current models. The latest lineup is Claude Fable 5.2, Claude Opus 5.6, Claude Sonnet 5.6 and Claude Haiku 5.5. If the slide has room for capabilities as well as strengths, all current models accept text and image input, produce text output, work across languages and support tool use.